Impossible days, global-period unbundling, opt-out billing, third-party liability (TPL), OIG or state exclusions, and NCCI PTP/MUE coding edits are claim problems that a rule engine can find. Anthropic's Claude for Healthcare fraud-detection skill handles them without calling a model at all, using a set of 22 deterministic checks labeled D1 through D22. That model-free sweep over the claims is the stage called Detect, and it comes before any judgment by Claude.